Marcus, a backend developer, wrote a nightly job that pulls every colleague's spending cap and usage into a finance dashboard. When the job fails, his log shows only "400", and he has been searching the raw response text by hand to learn why.

His job calls the Claude API's List Effective Spend Limits endpoint (`GET /v1/organizations/spend_limits/effective`), which is supported for Claude Enterprise organizations only, not for Claude Console organizations. The endpoint puts its specific error code in a fixed place in the response body: `error.details.error_code`. The code it defines is `organization_type_not_supported`, sent with HTTP status 400.

Marcus can read that field directly from a saved error response:

```bash
jq -r '.error.details.error_code' response.json
```

Logging this value next to the HTTP status replaces the manual search. The endpoint can also return the general HTTP errors, so the status belongs in the log as well.